Expecting a cut-down feature set, Henrik starts writing a fallback. His elevator-installation helper is moving from the first-party Claude API to Microsoft Foundry, and he assumes that he will have to prompt Claude to copy quotes from the manuals and parse them himself.

The fallback is unnecessary. Citations, the feature that returns the exact document passages supporting Claude's claims, have the same listed support on Microsoft Foundry as on the Claude API: available in the Messages API, on all models. He keeps sending each manual as a `document` content block with `enabled` set to true in its `citations` field.

Staying with the built-in feature also has advantages over prompting for quotes. The API extracts each passage into a `cited_text` field directly, and `cited_text` does not count toward output tokens, so he might see cost savings.